**Do I have to send all three limit kinds?**

*Our LLM gateway only enforces a weekly cap. I assumed the `/api/oauth/usage` response for Claude Desktop needs placeholder entries at 0% for the others. Right?*

No placeholders. The `limits` array itself is required, but it should contain one entry per limit you really enforce. Claude Desktop understands three values of `kind`: `session` means a 5-hour limit, `weekly_all` means a weekly limit, and `spend` means a spend limit. Omit any kind your gateway doesn't have. For your weekly-only cap, the body can be:

```json
{"limits": [{"kind": "weekly_all", "percent": 18, "resets_at": "2027-01-11T00:00:00Z"}]}
```

When a particular user has no limit, keep the key and send an empty list:

```json
{"limits": []}
```